The wildcard at the end of `workspace/*` bothers a developer at an escape-room hint service. Her key policy already limits encryption and decryption to two workspaces, but she wants every kind of call on the key limited to those two.

The narrowest scope for customer-managed encryption keys (CMEK) on Claude Platform on AWS does this, `kms:DescribeKey` included. In both service principal statements, she replaces the `aws:SourceArn` value with a JSON array of full workspace ARNs, each in this form:

```text
arn:aws:aws-external-anthropic:<REGION>:<AWS_ACCOUNT_ID>:workspace/<WORKSPACE_ID>
```

`<WORKSPACE_ID>` is the workspace ID, recognizable by its `wrkspc_` prefix. The compartment ID doesn't belong there. `<AWS_ACCOUNT_ID>` is the account that hosts the organization. With the arrays in place, the `StringEquals` entry that lists compartment IDs is optional. Each array must include every workspace that the key is already attached to.